**How a tool use cycle with thinking fills the context window**

In the Claude API, the context window is all the text a model can reference while producing a response, including the response itself. Combining thinking (the reasoning Claude emits in thinking blocks) with tool use creates a cycle that spans several requests, and each request adds to the window.

The cycle opens with a request whose input is the tools configuration and the user's message. Claude answers with three kinds of output: a thinking block, a text response and a tool use request. The input and the output both occupy the context window, and all three output components are billed as output tokens.

Next, the application runs the tool and sends the outcome back. This second request carries every block from the first turn together with the new `tool_result`. The thinking block that came with the tool request belongs in that input, complete and unmodified, with its signature.

Some models, namely Opus models before Claude Opus 4.5, Sonnet models before Claude Sonnet 4.6 and Haiku models through Claude Haiku 4.5, strip previous thinking blocks from history. Even on those models, the thinking attached to a tool request remains beside its tool result and consumes context until the next user turn.

Having received the result, Claude replies with text alone. It does not think again until another `user` message arrives, unless interleaved thinking, which permits reasoning between tool calls, is enabled. When that new `user` turn does arrive, it falls outside the tool use cycle, so Claude produces a fresh thinking block and carries on from that point.